**Backlog tickets for a podcast transcript summarizer on Claude Platform**

**POD-11: Migrate the Files API code.** The upload module still uses `files-api-2025-04-14`. Follow the migration steps given on the Files API documentation page. Done when those steps are applied and upload, download and file references in messages all pass their tests.

**POD-12: Add file expiration.** Transcripts are needed only while an episode is being summarized. File expiration in the Files API uses `expires_in_seconds`, so implement it with that identifier. While in this module, confirm that the transcript format is among the documented supported file types.

**POD-13: Summarize the back catalog through the batch API.** Build requests in the format that the Batch Processing documentation defines, and use the endpoints listed there. Results come from polling, so the estimate includes a worker that keeps checking for them.

**POD-14: Report transcript sizes in tokens.** Use Claude Platform's token counting API. The Token Counting documentation page has usage and examples to start from.

**POD-15: Decide on User Profiles.** This feature attributes requests to profiles. Begin with `how-user-profiles-work`, which explains who needs profiles, and close the ticket if this product does not. Otherwise split the work in two: take the create and attribution code for the team's SDK from `attribute-requests`, and take the update and delete code from `manage-profiles`.

Suggested order: POD-11 before POD-12, because both change the same module.